**Putting together a checklist before we restrict our Claude organization by IP. Which networks do people tend to need on it?**

List every network before you turn on the IP allowlist (beta), because covered requests from unlisted addresses are denied. Your checklist should include:

- data centers
- CI systems
- offices
- VPNs
- proxies
- the workers of any self-hosted sandboxes

For each one, record its public addresses, both IPv4 and IPv6.

Be careful with home and mobile connections. Their addresses can often change without notice, so an entry that works today may stop matching later and block that person. The check that runs when you save looks only at your own current address, so it won't catch gaps elsewhere in the list.